**Slack channel set-up error codes (Claude Tag API, beta)**

`slack_channel_set_up_environment_not_found`, `slack_channel_set_up_settings_conflict` and `slack_channel_set_up_settings_refused` are the codes of three error detail objects in Anthropic's beta Claude Tag organization API. All three relate to a request that sets a Slack channel up. Each object includes `slack_channel_id`, the identifier of the channel the request set up, which starts with `slch_`.

```
BetaSlackChannelSetUpEnvironmentNotFoundErrorDetails
  error_code: "slack_channel_set_up_environment_not_found"
  slack_channel_id: string

BetaSlackChannelSetUpSettingsConflictErrorDetails
  error_code: "slack_channel_set_up_settings_conflict"
  slack_channel_id: string

BetaSlackChannelSetUpSettingsRefusedErrorDetails
  error_code: "slack_channel_set_up_settings_refused"
  slack_channel_id: string
```